# Approved, Denied, Pending: Comparing the Three Outcomes

The Prior Authorization Review Skill in Anthropic's anthropics/healthcare repository is a Claude Code skill for payers. Its second subskill, Decision & Notification, generates the final authorization decision, and much of its output depends on the outcome.

| Outcome | Content generated | Shown in the final summary |
|---|---|---|
| APPROVED | Authorization number | Authorization number, valid dates, approved services, any limitations, brief rationale |
| DENIED | Denial rationale | Specific denial reasons with policy references, appeal rights information |
| PENDING | Specific documentation requests | Response deadline, required documentation list |

The `decision` object in the record file `waypoints/decision.json` has the same fields for all three. Its `outcome` field takes APPROVED, DENIED or PENDING. The `auth_number` follows the pattern PA-YYYYMMDD-XXXXX, and `valid_from` and `valid_through` are YYYY-MM-DD dates. Those three fields and `limitations` can be null. A true/false `override_applied` field completes the object.

Several outputs are common to every outcome. Each decision comes with a provider notification letter, a complete audit trail and a final decision package. Each letter, whether it approves, denies or pends, must also open with this disclaimer, placed prominently before any other content:

```
⚠️ AI-ASSISTED DRAFT - REVIEW REQUIRED
Coverage policies reflect Medicare LCDs/NCDs only. If this review is for a
commercial or Medicare Advantage plan, payer-specific policies were not applied.
All decisions require human clinical review before finalization.
```

LCDs and NCDs are the Medicare coverage policies that the review reflects, so a commercial or Medicare Advantage letter carries the warning that the payer's own policies were not applied.